**Headers for canceling a Claude dream?**

The Claude API's Cancel a Dream endpoint, `POST /v1/dreams/{dream_id}/cancel`, accepts three headers that are all marked optional:

- `anthropic-version`, a string
- `anthropic-beta`, an array of beta names
- `anthropic-workspace-id`, a string

Anthropic's example requests send these values for the first two:

```
anthropic-version: 2026-10-21
anthropic-beta: dreaming-2026-04-21
```

The example for Claude Platform on AWS also sends `anthropic-workspace-id: $ANTHROPIC_AWS_WORKSPACE_ID`. Authentication is separate from these three headers; against `api.anthropic.com`, the example uses `Authorization: Bearer $ANTHROPIC_API_KEY`. The endpoint stops a `pending` or `running` dream (an asynchronous job that reorganizes a memory store) and is part of the Dreams API, which is in research preview.